Ravi maintains developer tooling for a game studio. His projects already have a working `.mcp.json` file, and he would like to push those same server definitions out to the whole studio. After copying the entries over, he notices one server never shows up for anyone, while the rest do.

The explanation lies in how Claude Code's `managedMcpServers` managed setting treats its entries. It accepts the same entry shape as `.mcp.json`, so the definitions he copied were in the right format. However, any entry that names a command to run is skipped. The missing server was defined that way. The setting provides HTTP or SSE MCP servers, so the fix is to check each copied entry and keep only HTTP or SSE servers in `managedMcpServers`; a server defined by a command cannot be distributed to users through it.